Before approving a trial, a data team lead asks which models will do the work if nobody changes any settings. For the knowledge-wiki quickstart in anthropics/claude-quickstarts, the defaults split the agents into two groups. The agents that read run on `claude-haiku-5-5`: these are the extractors, the resolver, the analyzers, the organizer and the analysts. The lead agent, which writes the build's workflow, runs on `claude-sonnet-5-5`, and so does the raw-documents baseline, the larger model that searches the documents with no wiki for comparison. The recorded `core` run used this pairing of Claude Haiku 5.5 and Claude Sonnet 5.5, with thinking at the platform's default, and cost about $16 at list price. The team's own run will vary with model choice and with API pricing at the time.